**The Batches API and `fallbacks` do not combine**

The Batches API rejects `fallbacks`, the beta Claude parameter that lets another model re-run a request after Claude Fable 5.2 declines it. Server-side refusal fallbacks are consequently not an option in batch processing. Three cloud platforms lack the parameter too: Amazon Bedrock, Vertex AI and Microsoft Foundry. Claude Platform on AWS is a separate case, in that Anthropic's documentation does not list the parameter for it.